It is the last day of the month, and a part-time bookkeeper for a catering business has used Claude to look over the company's spending. She has an analysis and a suggested next step in front of her, and she wonders whether she can act on them without checking.

The listing for the Mercury plugin, which connects a Mercury account to Claude, tells her to check first. It warns that "AI-generated responses and suggested actions may vary and are not guaranteed," and it adds: "Please review outputs before taking action."

The warning covers two things: the responses themselves and the actions that are suggested. Because neither is guaranteed, the bookkeeper reads the analysis and the suggestion herself before she changes a transaction or goes ahead with a payment.